`degraded` and `not_ready` are the two readiness answers that point to trouble on a self-hosted Claude Managed Agents server in the development Compose stack. When `degraded` lasts, the server may be calling itself instead of the Claude API, which happens if `docker compose up` ran with `ANTHROPIC_BASE_URL` set to `http://127.0.0.1:8400`. If that isn't the cause, the server log shows what failed:

```bash
docker compose logs -f cma-server
```

A `not_ready` answer contains a check whose state is `failed`, such as `upstream` (Claude API key rejected) or `database`.